Automatic resumption of paused server-side tool turns is not free in terms of a runner's iteration allowance. If a code execution task pauses three times and the Claude SDK tool runner (beta) resumes it three times, three iterations are spent on those resumes. This holds for the releases that resume `pause_turn` responses by themselves: `anthropic` 1.1.0 and later for Python, and `@anthropic-ai/sdk` 0.121.0 and later for TypeScript. The setting these resumes count toward is `max_iterations`.